Mechanics at a bicycle-repair chain dictate notes, and a tool on the Claude API turns them into work orders. After a prompt change, the eval's overall quality number fell. The developer cannot tell whether the orders became wrong, messy or just long, because one grading call blends everything into a single holistic score.

Atomic checks solve this by scoring independent properties as separate metrics:

```
{correct, formatted, concise}
```

Separate metrics have three advantages over a blended number. They are more reproducible, they are easier to calibrate, and they are diagnostic: a drop in `formatted` with `correct` unchanged points directly at the layout instructions.

When an LLM judge (a model that grades outputs) does the scoring, prefer a separate judge call per property. For the work orders, that means one call for correctness, one for formatting and one for concision.